**Cutover checklist: replacing a customer's API key with Linked billing**

Work through this list for each customer whose own Claude API key your product stores. Linked billing is part of Claude Platform OAuth, a Beta Service that can change and might not be suitable for production use. It ties the customer's Claude organization to a user profile in your organization, so that the customer pays for requests that you send.

*Before you commit*

- [ ] List the features that this customer's workload uses. Message Batches, Claude Managed Agents and billable code execution can't bill a customer, so their cost becomes yours.
- [ ] Find out whether Anthropic has limited your organization to billing customers. Such an organization can't use those three features at all.
- [ ] Account for where the requests will run: in your organization, under your rate limits and your data terms.
- [ ] Note what stops applying. The customer's zero data retention, business associate agreement (BAA), customer-managed encryption keys (CMEK) and IP allowlist don't cover these requests.

*The move itself*

- [ ] Link the customer and store their `connection_id`.
- [ ] Stop using their key. Send their requests as your operator service account, with `bill_to: "user_profile"` set in `billing_policy`.
- [ ] Delete the stored API key.
- [ ] Tell the customer that you deleted it.

*What you'll see afterward*

On the User profiles page in the Claude Console, the customer's traffic raises the profile's **Requests** and adds nothing to **Your spend**. The figures refresh about once an hour, and a request can take a few hours to appear.